A travel startup's agent answers quick questions about flights without trouble, but it fails whenever someone requests a detailed three-week itinerary. The server asks for answers to be delivered as they're written, and the company's relay holds each answer back before passing it along.

On self-hosted Claude Managed Agents, this is a streamed reply delayed by buffering in the model gateway, the relay between server and model. If buffering holds a reply longer than `limits.stream_idle_timeout` (5 minutes by default), the server retries until the turn fails.

Turn off buffering in the model gateway. If that isn't possible, turn off streaming: raise the gateway and proxy read timeouts to match `limits.model_call_timeout` (20 minutes by default), use the `gateway` provider after removing settings that it rejects, and set `inference.gateway.streaming` to `false`. Then apply the change.